To cap the tokens in a single Claude API response with a hard limit that the API itself enforces, a developer sets `max_tokens`. To give the model a token count that spans every request in a loop, one it can watch and pace itself against, the developer uses a task budget instead. The first is a stop, hidden from the model and scoped to one response. The second is a signal, visible but unenforced.